A protocol designer is drafting an optional add-on for the Model Context Protocol (MCP). Different deployments want it to behave a little differently, and her workaround is to write three nearly identical add-ons, one for each variation.

MCP extensions have a place for fine-grained configuration. An extension is an optional addition to the MCP specification that defines capabilities beyond the core protocol, and under SEP-2133, created on 2025-01-21, extensions may have settings. These settings are sent in client/server messages.

She can therefore consider a single extension, with one identifier in the format `{vendor-prefix}/{extension-name}`, and express the variations as settings that travel in those messages. Settings are allowed but not required of an extension. Since SEP-2133 is a historical record of the accepted design, she should take the authoritative requirements from the current MCP specification and its changelog.